**Architecture review: a shared worker for a Claude Agent SDK product**

*Proposal.* One long-lived worker process runs the Claude Agent SDK and takes jobs from a queue that all end customers share. Each customer has a user profile, whose `uprof_` ID tells Anthropic which end customer a request is for. During the pilot, the worker signs in with an engineer's claude.ai login.

*Finding 1: the shared process can't carry the right ID.* The Claude Agent SDK, like Claude Code, sends the ID as a custom header named `anthropic-user-profile-id`. A custom header applies to the whole process, so a worker that mixes customers would label all of their jobs with one ID. Run a separate process for each end customer. This method isn't the route on Amazon Bedrock, where the step is to contact the account team.

*Finding 2: the login is the wrong credential.* Replace the claude.ai login with a credential from the organization that created the user profiles.

*Finding 3: the verification step is thin.* The proposal relies only on the usage report from the Usage and Cost Analytics API (beta), grouped by `user_profile_id`. That report is available on the Claude API and on Claude Models on Google Cloud (Anthropic managed). If it returns nothing but a `null` row, it might be omitting the user profiles, so other checks are needed. The Logs page in the Claude Console won't help here, because it doesn't list Claude Agent SDK or Claude Code requests. Log the ID for each process, test the path with a malformed ID and a real one, and ask the account team what share of end-customer requests carry an ID.

*Decision.* Resubmit with per-customer processes.